**Q: The data is called "Sealed," so read-only project members can't see anything useful in our EFS bucket on Google Cloud, right?**

Not so. With Enterprise Frontier Safeguards (EFS, in beta) customer-owned storage, the Google Cloud Storage bucket can also hold Transcripts and Safety Case files, and those aren't sealed. Whoever downloads one can read it.

The bar for downloading is low. The Viewer role on the project lets a person download objects from every bucket in that project. People with the Editor or Owner role can go further and change or delete the objects.

Because these roles span all of the project's buckets, put more than one Anthropic organization in the same project only if you accept that access.